A designer who codes on a remote Mac tries to connect from Claude Desktop over SSH and gets this message:

```
Couldn't start Claude Code on <host>
```

His team uses Amazon Bedrock with an AWS profile on the Mac, and the AWS files live in a folder called `~/corp aws`.

The space in that name is enough to have the session refused. In a Claude Desktop SSH remote session that signs in with the host's profile (Claude Desktop 7.37095.0 or later, Linux or macOS host), each folder name in the AWS folder's path on the host can hold only letters, digits, and `. _ @ + = : ~ -`. The rule covers the home directory's name too, whichever folder is used.

A name such as `~/corp-aws` passes. It is set in `inferenceBedrockAwsDir`, which applies to both host and device.